**Choosing a value for `dispatcher.retentionDays`**

`dispatcher.retentionDays` sets how many days a sandbox must be stopped before the self-hosted Claude Managed Agents dispatcher on Kubernetes can delete the session's `/workspace` volume. Pick more days than a session's longest wait for a message plus your longest outage. Days that a sandbox spent stopped before you set the value count too, so deletions can begin within about 5 minutes of applying it. The dispatcher may also keep a volume longer than the setting, so archive any session whose files must go.